**We build on Claude through a Claude Console account. I assumed the organization endpoints work for every org, so can I call Get Connector?**

No. The Connectors API, which includes Get Connector (`GET /v1/organizations/connectors/{connector_id}`), is a beta available to Claude Enterprise organizations only. A Claude Platform (Claude Console) organization is not eligible, so your Console account can't use it. There is a second exclusion as well: organizations with HIPAA readiness enabled don't have access to the Connectors API. To retrieve a Connector, which is a remote MCP server an organization has added, you need a Claude Enterprise organization without HIPAA readiness enabled.